**Choosing where `claude --cloud` sessions run**

When you have several Claude Code cloud environments (configurations of network access, variables, secrets and a setup script), you can decide from the terminal which one CLI-created cloud sessions use by default, including those launched with `claude --cloud`. You pick from environments that already exist, and no session starts when you do. Creating or changing an environment happens in the environment selector instead. The command that shows the picker is:

```text
/remote-env
```